An agent system prompt can name an unusual situation and, on the same line, say exactly how to handle it, in the form `[Edge case 1]: [Specific handling approach]`. It can likewise state quality standards with specifics, lay out its process as numbered concrete steps, and number its responsibilities from the primary task down to supporting ones. These four conventions come from the Core Structure in `system-prompt-design.md`, a reference in the agent-development skill of Anthropic's plugin-dev toolkit for Claude Code plugins.